One local session 503 in the Compliance API comes with a minimum wait: read the seconds in the `retry-after` header, wait no less than that, and apply exponential backoff across attempts. The `page` cursor must not move forward while you retry. This handling applies when the API is unable to read a session's tags, a condition reported with type `overloaded_error` and a message beginning "The tags of one or more sessions can't be read right now."